**Setting callers and other options for tool search**

Direct calls and three code execution versions are the callers that can be listed for tool search in the Claude beta Messages API: `"direct"`, `"code_execution_20250825"`, `"code_execution_20260120"` and `"code_execution_20260521"`. They go in the optional `allowed_callers` array. The BM25 tool (`tool_search_tool_bm25`) and the regex tool (`tool_search_tool_regex`) both accept that array, along with `cache_control`, `defer_loading` and `strict`, none of which is required.

```json
{
  "type": "tool_search_tool_bm25",
  "name": "tool_search_tool_bm25",
  "allowed_callers": ["direct", "code_execution_20260521"],
  "defer_loading": false
}
```